**Features that keep a small artifact but no conversation content**

Some Claude API features can't work unless a limited technical artifact is held for a short time, yet they store neither the customer's prompts nor Claude's outputs. To learn what is held, read the Details column of that feature's row in the eligibility tables for zero data retention and HIPAA readiness. These features receive neither a plain "Yes" nor a "No"; their rating is "Yes (qualified)".